**Q: I had it in my head that parallel tool calling was still beta everywhere except Anthropic's own endpoint. Still true for Bedrock or Foundry?**

It isn't beta on either. Parallel tool use, meaning several tool calls from Claude in one response, has stable status on seven platforms:

- Claude API
- Claude Platform on AWS
- Amazon Bedrock
- Amazon Bedrock (bedrock-runtime)
- Microsoft Foundry
- Claude Models on Google Cloud (Anthropic managed)
- Claude Models on Google Cloud (Google managed)

Amazon Bedrock and its bedrock-runtime variant are both stable, and so are both forms of Claude Models on Google Cloud. You also need a model that supports the feature; `claude-opus-5-6`, `claude-sonnet-5-6` and `claude-haiku-5-5` are examples.